A freelance developer computed the sandbox address for a client's event seating chart and double-checked the arithmetic, yet Claude Desktop still shows an error where the chart should be. The client had added the connector themselves, typing the address with a slash at the end.

That slash is the cause. The chart is an MCP App, and its `_meta.ui.domain` value is `{hash}.claudemcpcontent.com`, where `{hash}` is the first 32 hexadecimal characters of the SHA-256 digest of the full connector URL. The hash covers the whole URL string, including scheme, path, and any trailing slash, so these two produce different values:

```
https://example.com/mcp
https://example.com/mcp/
```

Claude validates `ui.domain` against the URL it connects to, and hashing a different URL is a common reason for failure. The developer should hash the exact URL configured for the connector in Claude and put the new result in the field.